**A call needs an answer, yet the session isn't idle**

A pending call is not enough to idle a thread. As long as a script is computing, the server is executing some call, or the agent is producing a response, the status remains `running`, and a single thread in that state keeps the whole session from going idle. This timing comes from async tools, a beta feature of Claude Managed Agents. They move the moments of transition while introducing no new event types, stop reasons or statuses.